Every machine in a process development lab exports results differently. The plate reader gives spreadsheets, the cell counter gives PDFs, and another instrument writes plain text. The lab's data engineer wants them all in one format.

The Instrument Data to Allotrope skill in Anthropic's Bio-Research plugin does this conversion. It takes laboratory instrument output files and converts them to Allotrope Simple Model (ASM) format. The input types are PDF, CSV, Excel and TXT, which covers the engineer's spreadsheets, PDFs and text files.

The skill supports 40+ instrument types, including cell counters, spectrophotometers, plate readers, qPCR and chromatography systems. It's one of five analysis skills in the plugin, which works with Claude Cowork or can be installed directly in Claude Code.